The `aud` and `tid` claims of a v2.0 Microsoft Entra managed identity token play unequal roles in Claude API federation. `aud` holds the client ID of the audience app registration (the `<APP_ID>` GUID), and the Anthropic federation rule's `audience` field must always equal it exactly. `tid` holds the tenant ID. Matching it adds defense in depth only, because the issuer URL already pins the tenant.